`serverAuth` is required on a server certificate that you issue for an MCP tunnel in Claude Enterprise only under one condition: the certificate has an `ExtendedKeyUsage` extension. In that case the extension must include `serverAuth`. A certificate that has no `ExtendedKeyUsage` extension isn't subject to the rule. `AuthorityKeyIdentifier` works differently, since that extension must be present on every server certificate that you issue.